`CLAUDE_CODE_ENABLE_AUTO_MODE` no longer does anything in Claude Code. It is still accepted for compatibility with older releases. Auto mode is now available by default on every provider, among them Amazon Bedrock, Google Cloud's Agent Platform, Microsoft Foundry, and signed-in Claude apps gateway sessions. The variable mattered in v2.1.158 through v2.1.206, when it had to be set to `1` before auto mode became available on those providers.